The `azure-workload-identity` webhook injects `AZURE_FEDERATED_TOKEN_FILE`, `AZURE_CLIENT_ID` and `AZURE_TENANT_ID` into AKS pods that use Entra Workload Identity to reach the Claude API. The ServiceAccount needs the `azure.workload.identity/client-id` annotation with the managed identity's client ID. The pod needs the `azure.workload.identity/use: "true"` label and must run as that account through `serviceAccountName`.

```yaml
apiVersion: v1
kind: ServiceAccount
metadata:
  name: claude-inference
  namespace: inference
  annotations:
    azure.workload.identity/client-id: <IDENTITY_CLIENT_ID>
---
apiVersion: v1
kind: Pod
metadata:
  name: inference-worker
  namespace: inference
  labels:
    azure.workload.identity/use: "true"
spec:
  serviceAccountName: claude-inference
  containers:
    - name: app
      image: your-registry/inference-worker:latest
```